**Environment variable credentials: two fields to set**

An environment variable credential stored in a Claude Managed Agents (beta) vault has two security settings, each with a recommended value.

| Setting | SDK spellings | Recommended |
| --- | --- | --- |
| `injection_location` | Java, PHP: `injectionLocation`; C#, Go: `InjectionLocation` | Request headers only |
| `networking` | C#, Go: `Networking` | `limited`, listing only the hosts the key is for |

Configure both on every such credential. Self-hosted sandboxes do not offer environment variable credentials.